Morten Kleven, a digital marketing strategist at the Norwegian agency Layer, spent weeks validating Claude's output on live marketing data before rolling the Supermetrics integration out to clients. "When using AI for client reporting, trust is everything," he said. "I have not found a single hallucination or incorrect data point." This is Kleven's own finding from Layer's validation, as quoted in Anthropic's Supermetrics case study, which does not state which Claude model he validated.